`claude_artifact_connector_share_created` is recorded in the Claude Compliance API feed (GET `/v1/compliance/activities`) when a member turns on Live sharing for one of their connectors on an artifact. A connector here is an MCP server. From then on, the calls that the member approved run with that member's access when other people view the artifact, as far as the organization's sharing settings allow. The results of those calls can be saved in the artifact.